Lucía installed her command-line tools under her own Windows account and signs in to a private package feed. Since sandboxed commands run as a different account, she doubts they can find any of it.

Installing the Windows sandbox (alpha) of Anthropic Sandbox Runtime (srt) makes the tool directories of her user profile readable to sandboxed commands. These are the places where per-user tools install themselves, such as `AppData\Local\Programs`, `AppData\Roaming\npm`, `go` and `.nuget`, plus the configuration files that package managers read. Tools installed under the profile run, and npm, pip, NuGet, Maven, Gradle and git find her configuration, including the sign-in for the private feed.

Everything else in the profile stays unreadable: documents, desktop, downloads, projects and other applications' data under `AppData`. A listed set of credential stores is denied outright.